What should a team building a high-volume Claude agent turn on, and when? On day one, repeated tool definitions call for prompt caching. Reaching 10 tools, or seeing noticeable baseline context usage, is the point to load definitions on demand with tool search. Conversations long enough to make early tool results irrelevant come next and call for context editing. Last, repetitive chains of small tool calls that could run as a single batch are a reason to consider programmatic tool calling. This four-step order is a reasonable starting point on Claude Platform.